Enterprise Frontier Safeguards (EFS) is one of Anthropic's data handling arrangements for the Claude API, and its zero data retention form, EFS ZDR, is in beta. EFS is not a HIPAA-eligible service. Your Business Associate Agreement (BAA) with Anthropic does not cover it. The practical rule follows directly: do not send protected health information (PHI), meaning individually identifiable health information, to any workspace that uses EFS.